Organizations on a Claude Team plan or a Claude Enterprise plan can bring Claude into their Slack workspace through a beta feature called Claude Tag. Slack is the place where it currently runs. When checking whether a group is eligible, three conditions matter: the plan is Team or Enterprise, the group uses Slack, and beta status is acceptable to the people adopting it.